Calling Claude and managing an organization are separate tasks on Claude Platform, and a different kind of API key serves each one. An application that sends requests to Claude through the Claude API needs a Developer API key. If the goal is to manage the organization itself, the kind to use is the Admin API key.